**Review comments: an Agent SDK app and GitHub Action workflow moving to Claude Code 2.1.359**

The change under review updates an automation setup to Claude Code 2.1.359, released January 5, 2027. The setup runs auto mode and a permission tool passed with `--permission-prompt-tool`.

**Comment 1, on the allow rules.** The workflow runs this command and relies on a broad allow rule that matches it:

```
ls ~/build
```

A broad match no longer guarantees that it runs. In SDK apps and the GitHub Action, 2.1.359 made auto mode check Bash commands with syntax such as `$` or `~`, and it can refuse them despite a matching allow rule. Write an exact rule for the whole command if it should skip the check.

**Comment 2, on the permission tool.** It rewrites the tool's input and returns the result in `updated_input`. As of this release, an allow whose `updated_input` differs from the tool's input is refused. Rename the field to `updatedInput`.

**Comment 3, on the settings file.** It turns on the sandbox, so check it for mistakes before merging. A breaking change meant that some mistakes in such a file stop Agent SDK, `claude -p` and self-hosted sessions from starting. After a fix, any runners need a restart.

**Comment 4, no action needed.** Claude Code in GitHub Actions began loading feature flags without naming the repository or who started the run. No flag uses those names.